**Q: I changed the Tamberwick Home agent in single-agent-loop-kit, and the eval still runs clean with `KIT_MODEL=fake`. That means my new route works, doesn't it?**

It does not show that. In the support-desk example of anthropics/single-agent-loop-kit, `KIT_MODEL=fake` selects an offline stand-in model that follows keyword rules written for the app as it ships. The stand-in cannot choose a tool or a route that a change adds, so your new route was never picked. After a change, an offline run shows only that the old paths still work.

To exercise a new path before paying for a live run, the support-desk runbook points to unit tests with a scripted model.